A memory store's `access` value should be sent as `read_only` or `read_write` in self-hosted Claude Managed Agents releases after 0.16.0. The numeric values swap meanings in those releases. A client that keeps sending a number receives the other permission, and no error reports the change.